**Opus or Claude Fable 5.2 as the advisor for a Sonnet executor**

With the advisor tool (Claude Platform, beta), a Claude Sonnet model that handles complex tasks can stay in place as the executor, the model doing the work, and gain a higher-tier advisor model that gives it strategic guidance. The choice of advisor sets the tradeoff. An Opus advisor keeps total cost similar or lower. Claude Fable 5.2 as advisor maximizes the lift in quality. Since results are task-dependent, evaluate the pairing on your own workload.